Red flags come first when a TRES Finance report has any, key metrics come second, notable items third, and action items last, again only if there are some. The sequence ranks findings by importance so that the most important ones lead the summary. Claude is told to follow it by the `tres-report-analyzer` skill, which ships in the TRES Finance plugin for Claude Code and handles XLSX report exports from TRES Finance.